A developer who moves a refused Claude API request to another model would rather not pay twice to cache one conversation. Claude Platform handles this by billing the retry at cache read prices (which vary from model to model), on one condition: the retry has to include the credit token that came with the refusal. The feature that does this is called fallback credit, and it is in beta behind the `fallback-credit-2026-07-01` header.